**What `locations/global` in the URL does and doesn't control**

The word `global` in a `claude.googleapis.com` base URL says nothing about where inference happens. It is the default location for Claude Models on Google Cloud (Anthropic managed), and you should leave it unchanged. Inference placement is a separate matter, and restricting it to the US means including `inference_geo: "us"` in every request. The environment variable behind the location value is `ANTHROPIC_GOOGLE_CLOUD_LOCATION`.